In an interactive-fiction app, the narrator's words appear as they are generated, and every call goes through a function with incremental delivery hard-coded. The developer reused that function to load the big world-lore prompt at launch and received an `invalid_request_error`.

Loading the prompt early is a Claude API prompt cache pre-warm, a request with `max_tokens: 0`. It cannot be streamed: the API rejects `max_tokens: 0` combined with `stream: true`. The pre-warm has no text to deliver anyway, since it returns immediately with `content: []`, `stop_reason: "max_tokens"` and a populated `usage` block. Send it as a plain call, shown here in the Python SDK:

```python
client.messages.create(
    model="claude-opus-5-6",
    max_tokens=0,
    system=[{
        "type": "text",
        "text": WORLD_LORE,
        "cache_control": {"type": "ephemeral"},
    }],
    messages=[{"role": "user", "content": "warmup"}],
)
```

If story requests set adaptive `thinking` or `effort`, add the same values here.